Anthropic's checks on a customer-owned storage bucket in Amazon S3 (Enterprise Frontier Safeguards, beta) fail when they find that the setup was changed in a way that isn't allowed. Once your bucket and the IAM roles exist, leave four things alone: the bucket, the bucket policy, the KMS key's policy, and the roles. A single change is permitted afterward, which is setting `ReviewExpiryDays`.